The Kit MCP connects Claude to an account at Kit, an email marketing service for creators, and includes ten tools whose names begin with `create_`:

- `create_broadcast`
- `create_custom_field`
- `create_landing_page`
- `create_product`
- `create_sequence`
- `create_sequence_email`
- `create_snippet`
- `create_subscriber`
- `create_tag`
- `create_webhook`

Each name ends with the kind of item that the tool creates, from broadcasts and sequences to webhooks.